# Code review: adding prefetch and bigger pages to a Claude claims agent

**Change under review** (Python, Claude API, Opus 5.5 at medium effort). `desk_agent` is the application's own module that builds tool definitions and the opening user turn, and `cfg.loop` lists the enabled options.

```python
prefetch, big_pages = "prefetch" in cfg.loop, "big_pages" in cfg.loop
tools = desk_agent.tool_specs(big_pages=big_pages)
first = desk_agent.first_turn(task, prefetch=prefetch, big_pages=big_pages)
```

**On `prefetch`.** Every task starts with `get_claim` for the claim named in the request, and quotes also need page 1 from `get_estimate`. Because those calls are known in advance, running them in code and putting the results in the first user turn saves the model a round trip. Any lookup that a task always does first is a candidate.

**On `big_pages`.** This doubles the estimate lines or ledger rows per lookup. It helps tasks that page through long results, since they need fewer lookups.

**Objection raised: prompts get longer.** They do, by design. Both options spend input tokens to cut the number of calls, and each avoided call is one less time to first token (TTFT) to wait through. It is the reverse of trimming what each request sends.

**Evidence.** The Claude Cookbook's latency eval (November 2026) tested both on Opus 5.5 at medium effort. p50 is median task latency and p90 the 90th percentile.

| Setting | Correct | p50 | p90 | Calls per task |
|---|---|---|---|---|
| Baseline | 98.4% | 6.2s | 11.8s | 3.5 |
| + prefetch | 99.4% | 5.3s | 12.1s | 2.4 |
| + bigger pages | 98.5% | 5.5s | 11.4s | 3.3 |

Prefetch cut p50 by 13% and bigger pages by 10%. Accuracy and p90 did not change significantly with either.

**Verdict.** Approved as a median-latency improvement, with no claim made for p90.